"It's only there for downloads," says the developer of a résumé-formatting agent about a code-hosting site on the agent's permitted list. Claude Managed Agents (beta) does not make that distinction. An environment grants network access by host, not by operation, so a host in `allowed_hosts` accepts uploads from the sandbox too, such as `git push` and package publishing.

Giving the agent no token for that site does not close the path. The sandbox can use any credential that a command supplies, even one that someone hid in text the agent reads, such as a submitted résumé. A prompt injection could use any host the sandbox can reach to copy files out of it.

The developer lists only hosts the company operates or trusts, and sets a permission policy (`permission_policy`) on the `bash` tool if the agent keeps it.